The reverse proxy at a dairy cooperative strips every header that is not on a list. Its maintainer has to extend that list for the new service that approves Claude requests, and guessing from one captured call seems fragile.

Requests from Inference hooks (Claude Enterprise organizations only) carry up to three groups of headers to the AI security server, the HTTPS service that returns verdicts. The first group is fixed and on every request:

```
Content-Type: application/json
User-Agent: anthropic-dlp/1
Accept-Encoding: identity
```

The second group is custom request headers, present if the administrator configured any. The third is the `webhook-*` signature headers, which appear once the organization has a signing secret. A call captured before the secret existed would not show that third group, so the list should pass `webhook-*` headers along with the fixed and custom ones.